**What comes back after a vault is deleted**

Once the Claude API has deleted a vault, the caller receives a small confirmation object. It carries a `type` field, a `vault_id` field and a deprecated `id` field that repeats the value of `vault_id`. Code that sends `DELETE /v1/vaults/{vault_id}` to the beta Delete a Vault endpoint reads the result from these three fields. The object's type name is `BetaManagedAgentsDeletedVault`.